**Since newer Anthropic SDKs quit sending `skills-2025-10-02` from the beta Skills namespace, is that namespace pointless now?**

It still has a job. On releases where `client.beta.skills` no longer sends that header, such as Java SDK 2.59.0, Go SDK 1.68.0, C# SDK 12.44.0 and Python SDK 1.2.0 or later, it accepts beta names for Claude Skills API features that are in beta. How you supply a name depends on the language:

- `betas` is the general form, used in Python for instance.
- C# and Go use `Betas`.
- Java uses `.addBeta()`.
- Rust uses `.add_beta()`.

The Skills API itself is out of beta and needs no header, so ordinary calls can go through `client.skills`. The beta namespace on these releases returns the same shapes, under beta type names such as `BetaSkill`.